**Installing a Claude Code plugin and knowing whether it is active**

A newly installed plugin in Claude Code may already be active, because activation can happen during the install. The install summary settles the question: it says either that the plugin was activated or that `/reload-plugins` has to be run. Installing is one job of the `/plugin` command, whose subcommands include `install`, `list`, `enable`, and `disable`. Leave the subcommand off and you get the plugin menu.